**Protecting personal data while Claude works in apps and websites**

Your personal data and system security stay out of harm's way when Claude's clicking, typing and browsing happen somewhere cut off from your main system. That separation is crucial, since it is what allows Claude to work with applications and websites safely. The rule that follows applies to computer use, the feature through which Claude controls a desktop like a human would: run it in an isolated environment every time.